**I'm an admin and just added a skill and changed the custom instructions for our channel. Why is Claude acting like nothing changed in our ongoing Slack thread?**

A running Claude Tag thread isn't told about configuration changes made after it started. That covers a new connection, plugin, skill, repository grant, or custom instruction. Skills, plugins, and custom instructions are locked in when the thread starts. A connector added mid-thread does work there, but Claude won't announce it, so you have to ask for the service by name.

A new thread starts from the current configuration of its scope, the level where an admin sets identity and access. After changing a scope, start a fresh top-level thread to see the change.